NTFS discretionary ACLs (access control lists) enforce filesystem isolation in Anthropic Sandbox Runtime (srt) on Windows (alpha). The `srt-sandbox` account has no inherent rights on the calling user's files, so `initialize()` writes additive, inheriting explicit ACEs (access control entries). They are written for the sandbox account and, for `allowWrite` roots, for the sandbox group and an identifier of the root's own. A path's existing security descriptor is never rewritten or replaced.